**`client.messages.create` for the final request after a tool call**

`client.messages.create` is the Python call that sends the final Claude API request once a tool has been run:

```python
client.messages.create(
    model=model,
    max_tokens=1000,
    messages=messages,
    tools=[get_current_datetime_schema]
)
```

In this pattern, `messages` holds the full conversation history, including the user message with the tool result, and `tools` repeats the tool schema, here `get_current_datetime_schema`. Claude answers with a final message that incorporates the tool's output into a natural response for the user.